From a terminal, an administrator can create, list and archive the service accounts, federation issuers and federation rules of an Anthropic organization, provided the shell holds an `org:admin` OAuth token. API keys are rejected for these Claude Admin API resources, and the `ant` CLI uses `ANTHROPIC_API_KEY` over `ANTHROPIC_AUTH_TOKEN` when both are set. With only the token in place, the commands are `ant beta:organization:service-accounts`, `ant beta:organization:federation:issuers` and `ant beta:organization:federation:rules`, each followed by `create`, `list` or `archive`.

```bash
unset ANTHROPIC_API_KEY
ant beta:organization:federation:issuers list
```